**When exactly does `canUseTool` fire? It's silent in `dontAsk` mode.**

*Claude Agent SDK. The callback is registered in my query options, but I get no prompts.*

Once you pass `canUseTool` (`can_use_tool` in Python) in the query options, it fires when Claude wants to use a tool that nothing earlier in the permission flow has approved. Those earlier steps are deny rules, the permission mode and allow rules. There is an exception: in some configurations Claude Code doesn't call the callback, and `dontAsk` mode is one of them. The silence you see in that mode is therefore expected and doesn't mean that your registration failed. For calls that run without the callback, a `PreToolUse` hook can allow, deny or modify them.